The Campaign Monitor connector for Claude can't see personal information about individual subscribers. Names, email addresses and who opened what are examples of the details hidden from it. The connector, which links Claude to the Campaign Monitor marketing platform, does report opens, clicks, bounces and unsubscribes for a sent campaign, but it has no view of which particular subscriber opened it.